**Passphrase-protected identity files in Claude Desktop**

An identity file with a passphrase is handled differently by Claude Desktop's two SSH clients. With the device's OpenSSH client, the app asks the user for the passphrase after the host's key has been verified. The Microsoft Store app with `sshTransport` set to `system-openssh` is an exception, as it can't ask for a key passphrase. The built-in SSH client skips such a file, so the user needs to load the key into the SSH agent or use an unencrypted key.